**Recipe: classify a server-side fallback response in Python**

*Problem.* A service sends Claude Messages API requests with `fallbacks` and the `server-side-fallback-2026-07-01` beta, so the API may rerun a refused request on another model. The service needs to label each non-streamed response correctly.

*Solution.* The function takes the response JSON parsed into a dictionary:

```python
def classify(body):
    attempts = body["usage"].get("iterations") or []
    ran = any(a["type"] == "fallback_message" for a in attempts)
    refused = body["stop_reason"] == "refusal"
    if ran and not refused:
        return "fallback answered"
    if ran:
        return "fallback ran, still refused"
    return "refused" if refused else "answered"
```

*Why two checks.* The `fallback_message` entry says that a fallback model was run. It is silent on the result, because a fallback model can decline as well, in which case the service receives the last refusal. Only a `stop_reason` other than `refusal` shows that the fallback model answered.

*What `iterations` holds.* There is one entry for each attempt. Every entry carries its own `model`, `input_tokens`, `output_tokens`, `cache_read_input_tokens` and `cache_creation_input_tokens`. In a sample response where `claude-opus-5-5` declined, that attempt is typed `message` and shows 535 input tokens and 0 output tokens. The `fallback_message` entry shows 412 and 264, the same numbers as the top-level `input_tokens` and `output_tokens`.

*Other places to look.* The usage array is one of three signals. `body["model"]` names the model that answered. Inside `body["content"]`, a block of type `fallback` marks the point at which one model handed over to the next, with `from`, `to` and `trigger` fields. Code that displays content should expect that block alongside `text` blocks. Streamed responses have their own handling.